A lawyer at a mid-sized firm represents two clients on separate deals and asks whether the plugin might pull details from one file while she works on the other, or change her files without telling her. Two rules in the `matter-workspace` skill of the commercial-legal plugin, in Anthropic's claude-for-legal repository, address this. First, the skill never reads across matters unless `Cross-matter context` is set to `on` in the practice-level CLAUDE.md, the file that holds the practice profile. A matter here means one client's or engagement's workspace. Second, the skill's instructions tell Claude to "Show the user what changed and confirm before writing." When she runs `/commercial-legal:matter-workspace` to switch or close a matter, she is meant to see the change and approve it first.